**Q: Can Cowork only read my files, or can it tidy them up too?**

It can organize them. Claude in Cowork can create folders, move or copy documents, and save new files, working through the Claude Desktop app while the app is open. After onboarding a vendor, you might want everything gathered in one dedicated folder. This follow-up prompt creates the folder, moves the MSA (master service agreement) into it, and saves a new text file:

```
Create a folder called Meridian-Solutions in ~/Documents/Vendors and move the MSA there. Also save a copy of their contact details as a text file.
```

Replace the vendor name and path with your own, and say whether you want documents moved or copied.